# Timeline of a DestVI Run, from Shared Genes to Co-occurrence

DestVI is a scvi-tools method that estimates cell type proportions at each spot of a spatial transcriptomics sample using a single-cell reference. The scvi-tools skill in the Bio-Research plugin (`anthropics/knowledge-work-plugins`) packages it as the function `deconvolve_spatial`. Stages 1 to 6 happen inside that function, and stage 7 runs afterward.

**Stage 1: gene matching.** The reference (`adata_ref`) and the spatial data (`adata_spatial`) are both subset to their common genes.

**Stage 2: counts.** Either object that lacks a `counts` layer receives one copied from `X`.

**Stage 3: reference model.** `scvi.model.CondSCVI`, the reference model that DestVI requires, is trained on the single-cell data.

**Stage 4: spatial model.** DestVI is built from the trained reference model, trained and queried for proportions.

```python
spatial_model = scvi.model.DestVI.from_rna_model(
    adata_spatial,
    ref_model
)
spatial_model.train(max_epochs=max_epochs_spatial)
proportions = spatial_model.get_proportions()
```

**Stage 5: annotation.** Every reference cell type gets a `prop_{cell type}` column in `adata_spatial.obs`. Each spot is also assigned a dominant type: `idxmax(axis=1)` picks the proportion column with the highest value, and the prefix is stripped from its name.

```python
prop_cols = [f'prop_{ct}' for ct in cell_types]
adata_spatial.obs['dominant_type'] = adata_spatial.obs[prop_cols].idxmax(axis=1)
adata_spatial.obs['dominant_type'] = adata_spatial.obs['dominant_type'].str.replace('prop_', '')
```

**Stage 6: return.** The function ends with `return adata_spatial, ref_model, spatial_model`, handing back the annotated spatial AnnData, the CondSCVI model and the DestVI model in that order.

**Stage 7: cell type interactions.** With `dominant_type` in place, squidpy (`sq`) builds a spatial neighbor graph, computes co-occurrence on the dominant type and plots it.

```python
sq.gr.spatial_neighbors(adata_spatial)
sq.gr.co_occurrence(adata_spatial, cluster_key='dominant_type')
sq.pl.co_occurrence(adata_spatial, cluster_key='dominant_type')
```